**Which Opus version to run on Bedrock before confirmation arrives**

If zero data retention is a requirement for you, the signal to wait for is a confirmation of your account from either the AWS or the Anthropic account team. Until it arrives, Amazon Bedrock either retains Claude Opus 5.6 prompts and responses (when retention is on) or rejects the requests (when it is off). The model to stay on during that period is Claude Opus 5.5.